# Where does this setting belong in Claude Tag?

Claude Tag sessions start from Slack and run in a sandbox, on an environment that an admin configures for the channel. When a session needs a value, a tool or access to a service, these questions identify the right place for it.

**Is it a secret or an API key?** Have an admin provision it as a channel connection, which holds a service's credentials. Claude Tag adds those credentials to requests at the network layer, outside the sandbox.

**Is it a value that isn't secret?** An environment variable fits. An admin sets variables on the environment that the channel's sessions run on, and every session in the channel reads them. Those values are readable in every session on the environment, which is why secrets belong in connections instead.

**Should the value differ from one person to the next?** Environment variables can't do this, because Claude Tag has no per-person environment to customize.

**Does every session in the channel need something installed?** An admin sets a setup script on the channel's environment. Whatever the script installs is already in place when each session in the channel starts.

**Does only one repository need the setup?** Write install steps in that repository's `CLAUDE.md` rather than adding to the environment's setup script.

**Does the whole channel need to reach a new service?** Ask an admin to add a connection. The change covers every session in the channel.

As an example, a channel might keep a region name in an environment variable, an analytics API key in a connection, a command-line tool used across projects in the setup script, and one project's dependency installation in that project's `CLAUDE.md`.